**We run hundreds of concurrent Claude streams per Node process. Which streaming call is lighter?**

Pick `client.messages.create({ ..., stream: true })`. The Anthropic TypeScript SDK streams over Server-Sent Events (SSE) in two ways, and this one returns only an async iterable of the stream's events. It uses less memory than `client.messages.stream(...)` because it doesn't build up a final message object.

```typescript
const client = new Anthropic();

const stream = await client.messages.create({
  max_tokens: 1024,
  messages: [{ role: "user", content: "Summarize the rules of chess" }],
  model: "claude-opus-5-6",
  stream: true
});
for await (const messageStreamEvent of stream) {
  console.log(messageStreamEvent.type);
}
```

The trade-off is convenience. Event handlers and accumulation come with `client.messages.stream(...)`, so with the lighter call no complete message is assembled for you.